A webhook failure in Inference hooks (Claude Enterprise only) is any exchange in which Anthropic gets no usable verdict from your AI security server. The category includes timeouts, any status other than 200 (redirects count), response bodies that are unparseable or oversized, and endpoints that can't be reached. Anthropic never converts such a failure into a deny. The organization's failure handling setting decides instead whether the affected request or file is blocked or goes ahead uninspected.